The pilot went well, and Leila, who runs internal communications at an architecture firm, now wants everyone in Slack to hear that Claude is available. The introductory messages were skipped at launch, and she was about to message colleagues one by one.

Claude Tag, which is Claude working in Slack channels on Team and Enterprise plans, can send them. Its admin page at `claude.ai/admin-settings/claude-tag` has a row named **Let people know they can talk to Claude**. Selecting **Notify members now** on that row and confirming makes Claude send its getting-started direct messages to the workspace's members. Once they have gone out, the row reads **Members notified**.

The row is absent if the organization paired a whole Slack Enterprise Grid, so this route isn't open there.